A hospital network's research office is getting Cowork through Claude Enterprise for the first time. Kwame, the administrator, has no past figures for this team and no idea what a normal month looks like. His fallback plan is to guess, then approve a little more whenever someone asks.

When usage is genuinely unknown, because there is no history or the surface is new, the approach for Claude Enterprise spend caps is to start tight and raise on evidence. Kwame sets a tight group cap, the per-member limit everyone in the group inherits, and treats each request for more as the usage evidence he needs to rightsize the budget.

Raising on evidence has a specific meaning. Once the first month backs it up, he re-bases the group's cap to observed usage, instead of approving small increments repeatedly. Moving a group cap is the budget owner's call, so he brings the usage story.